**Q: Zoom Video SDK on Linux: what do I need in place before joining a session?**

Three things, according to the Video SDK Linux preflight runbook in the partner-built Zoom plugin from Anthropic's knowledge-work-plugins repository:

- **App credentials.** The Video SDK app's SDK Key and Secret, stored server-side.
- **A session token.** This is a session JWT token, and the backend generates it.
- **Session fields.** `sessionName`, `userName` and the role type must be resolved before the join.

These make up step 2 of the runbook, "Confirm Required Credentials." They are also the first place to look when a join fails immediately, because the runbook attributes that symptom to an invalid or expired token or a session field mismatch.